# Meeting Minutes: Platform Group, Agenda Item "Claude on Our AWS Account"

**Question raised.** The product team has a working prototype built on the first-party `Anthropic()` client. The operations team wants access and invoices handled through AWS. The group asked whether both wishes can be met.

**Option presented.** Claude Platform on AWS gives access to the Claude Developer Platform through AWS infrastructure, and Anthropic remains the operator. Requests authenticate with SigV4 (AWS request signing), AWS IAM controls who may call the service, and charges are billed through AWS Marketplace.

**Discussion.**

- One attendee asked whether this is Amazon Bedrock under a new name. It is not. Bedrock is partner-operated, meaning that AWS runs the service. Its release schedules vary, and it carries a subset of features.
- Another attendee asked how quickly new API features would arrive. Since Anthropic runs Claude Platform on AWS, its API surface matches the first-party API with same-day parity. Some features are exceptions, so availability has to be checked per feature.
- The group noted that the two offerings exist side by side. A team that needs Bedrock's own ecosystem picks Bedrock. A team that needs AWS-native IAM and billing plus full Anthropic API parity picks Claude Platform on AWS.
- The prototype's author estimated the porting work as small. The constructor is replaced, while calls such as `client.messages.create(...)` and `client.beta.sessions.*` remain as written, along with bare model IDs like `claude-opus-5-6`.

**Decision.** The product team needs parity with the first-party API and uses nothing from Bedrock's ecosystem, so it adopts Claude Platform on AWS.

**Action item.** The prototype's author lists the API features in use and checks each one against the per-feature exceptions before launch.